**Q: Who decides which Claude model takes over after a refusal when the SDK does the retrying? I don't want it picked for me.**

You decide. Client-side fallback, a beta SDK middleware for the Messages API, retries a refused request on the models that you list, moving to the next one in your list each time. It also lets a conversation stay on the model that answered: a state object, one per conversation and passed with every request, makes later turns skip the model that declined. Wanting to choose the fallback models and keep conversations on the one that answered is a stated reason to use it. Weigh that against server-side fallback, which needs one request instead of two where it's available.